Moving an agent from one use case to an automation pattern that several teams can repeat is one of the listed lessons of a claude.com webinar, under the heading "From one-off to org-wide". The same session explains gathering feedback signals from people and converting them into updates to an agent's skills, so that one-off helpers grow into systems that compound across an organization. That session is "How Warp builds self improving agents on Claude".